**The XO Medtech plugin: purpose and contents**

XO Medtech is a plugin listed in the Claude marketplace. Its listing describes it as a way to work XO Medtech campaigns from an AI assistant, and it names five kinds of work: planning outreach, drafting in the user's own voice, running the daily to-do list, sending approved contacts to the user's CRM (customer relationship management system), and checking campaign health.

The plugin contains one connector and five skills. The connector is named Xo, and it connects to mcp.xomedtech.com. Each skill is a named task with a description of what it does and when it should be used. The five skills are campaign-health-check, daily-outreach-todo, draft-in-my-voice, plan-outreach-sequence and push-approved-to-crm.

Each skill name matches one of the five kinds of work in the plugin's description:

| Kind of work | Skill |
|---|---|
| Planning outreach | plan-outreach-sequence |
| Drafting in the user's voice | draft-in-my-voice |
| Running the daily to-do list | daily-outreach-todo |
| Sending approved contacts to the CRM | push-approved-to-crm |
| Checking campaign health | campaign-health-check |

A reader who remembers the five activities can therefore recall the five skill names, and the reverse also holds. The connector is the sixth component and the only one identified by an address, mcp.xomedtech.com. Its name, Xo, is shorter than the name of the plugin that includes it, XO Medtech.